**We call Claude through Claude Platform on AWS and are considering Google Cloud too. Will we lose OpenTelemetry traces by not using the Claude API directly?**

You keep them. API tracing, in which the Claude API emits OpenTelemetry spans for model requests and tool uses and sends them to a destination that you add, is available on three platforms: the Claude API, Claude Platform on AWS, and Claude Models on Google Cloud (Anthropic managed).

On each of them it covers both the Messages API and Managed Agents, and it works with all models, so neither the choice of model nor the choice between those two APIs removes tracing. What differs is access: on AWS you sign in to the Console through the AWS Console, and on Google Cloud `roles/claude.admin` lets you add and change destinations.